Anthropic's guide "How to prepare for AI-driven code modernization projects" says that, in its authors' experience, cost reduction has not been the driving goal of most modernization projects, although modernizing can reduce maintenance and operational costs. It states: "Risk reduction is often the most important modernization benefit." Organizations are advised to consider the risk of not doing the modernization. As an example, a system carrying unpatched vulnerabilities can mean a cyber breach or an outage severe enough to put the business itself at risk, and an unsupported runtime or a shrinking pool of engineers who understand the system exacerbates that risk.